Before a Model Context Protocol (MCP) proposal, called a SEP, can be formally reviewed, a group has to back it: a Working Group or the Core Maintainer group. One named person then represents that group. The backing goes only as far as getting the proposal to review, and whether it is formally accepted is decided separately. SEP-3398 (Release Cycle Updates), accepted on 2026-10-14, calls this requirement sponsorship.